**Delete file covers two kinds of file**

Delete file, in the Claude Enterprise Compliance API, works for chat files and project files alike, so one endpoint serves both. It removes the file permanently, although it does not delete a copy held in a chat's session in the cloud. Plain-text project documents (`project_doc` attachments) have their own endpoint, Delete project document, which takes a document's ID and permanently deletes that one document. Both endpoints require the `delete:compliance_user_data` scope.